Warning is level 2 among the four enforcement levels in the anthropics/claude-tag-plugins Code of Conduct. It covers a violation through a single incident or a series of actions. The person receives a warning with consequences for continued behavior and must have no interaction with the people involved for a specified period of time, including unsolicited interaction with those enforcing the Code. The restriction extends to community spaces and to external channels like social media. Violating these terms may lead to a temporary or permanent ban.